**The `anthropic-beta: ce-plugins-2026-09-01` header on List Plugins**

The header `anthropic-beta: ce-plugins-2026-09-01` is accepted by List Plugins (`GET /v1/organizations/plugins`) in the Claude API, but it is not required. A request that omits this beta header must send the `anthropic-version` header. List Plugins belongs to the Plugins API, which is available to Claude Enterprise organizations only and not to those with HIPAA readiness enabled. This request includes the beta header:

```bash
curl https://api.anthropic.com/v1/organizations/plugins \
    -H 'anthropic-beta: ce-plugins-2026-09-01' \
    -H "Authorization: Bearer $ANTHROPIC_API_KEY"
```